**When two Claude Code processes contend over renewing a login**

Claude Code processes on one machine share a refresh lock for renewing an expired claude.ai login. A session can end up waiting because another process holds that lock, or because a process exited and never released it. If the refresh doesn't advance during the wait, the session halts its request without sending it. The error shown begins `Could not refresh your login because another Claude Code process is refreshing it (or exited mid-refresh)`, and it does not mean the login was refused.